**Q: I was planning before-and-after photos for my next ad, but I heard platforms often restrict those. Does Anthropic's Small Business plugin say the same?**

It does. The plugin's ad-manager skill has an ad copy reference, `reference/ad_copy.md`, that tells Claude to watch platform rules. It names three kinds of content as restricted on most ad platforms: personal attributes, health claims, and before-and-after imagery. The cost it points to is time, since "A rejected ad wastes days." The warning covers most platforms rather than all of them, and the reference does not spell out each platform's policy. It sits alongside the skill's other rules for keeping ads out of trouble, such as never inventing a price.